**Questions and answers: Nico Christie and Shortcut**

**Who is Nico Christie?**
Christie is a co-founder of Fundamental Research Labs and leads Shortcut, the lab's AI spreadsheet tool, which runs on Claude. Earlier, Christie worked in financial consulting, where iterating on a single model before client sign-off could take a team weeks. Anthropic's case study quotes Christie as saying, "AI is coming for spreadsheets now the same way it did for coding."

**How large is Shortcut's user base?**
The case study reported more than 100,000 users at more than 1,000 companies, after the product scaled up from a consumer app. Ad agencies, hedge funds, and management consulting firms are among them, as are consumers.

**Does Shortcut change a workbook as soon as it is asked?**
It plans first. In planning mode, the stage before changes are executed, Claude reviews the workbook, identifies issues, and asks clarifying questions. After the plan is approved, execution goes to a fresh Claude agent, a handoff that keeps the execution context clean and focused.

**What did Christie say about Claude Opus 4.6?**
"It was a step change in improvement," Christie said. By Christie's account, Opus 4.6 made previously impossible hard tasks doable and medium tasks easy, while easy tasks were "just completely saturated." Christie called it a total change, in the same way it was for coding.

**What is Shortcut's mission?**
Christie's statement of it is "to give the feeling we get when using Claude to a billion spreadsheet users around the world." Christie also said that a billion or so people use Excel and that two billion use spreadsheets.